Where can an always-thinking managed agent and a direct Messages API call with thinking both run, on any Claude model? Three platforms cover that combination. Thinking (the step in which Claude works through a problem ahead of its reply) is available for all models through Managed Agents as well as the Messages API on the Claude API, on Claude Platform on AWS, and on Claude Models on Google Cloud (Anthropic managed).